**How do I compute the signature I should expect on a Zoom webhook?**

The Zoom plugin's authentication guide (in Anthropic's knowledge-work-plugins repository) does it in three moves. First it builds a message from the literal `v0`, the value of the `x-zm-request-timestamp` header and the JSON-stringified request body, joined with colons. Next it runs HMAC-SHA256, a keyed hash, over that message with your webhook secret as the key and takes the hex digest. Last, it puts `v0=` in front of the digest.

```javascript
const message = `v0:${req.headers['x-zm-request-timestamp']}:${JSON.stringify(req.body)}`;
const signature = crypto
  .createHmac('sha256', secret)
  .update(message)
  .digest('hex');

const expected = `v0=${signature}`;
```

Note the punctuation: the message begins with `v0:` and the expected signature begins with `v0=`.